Vega, an agentic cyber defense startup, established its accuracy baseline with the most capable Claude model and then worked backward, optimizing for cost and efficiency without losing quality. The deciding factor in choosing Claude was the range of the model family. CTO Eli Rozen explained in the Claude customer case study on Vega: "Claude gives us the ability to work within a single model family and apply the right level of intelligence exactly where it's needed across Haiku, Sonnet, and Opus."